**Case study: a recipe assistant grows from one call to a full Claude API request (TypeScript)**

The prototype of a cooking assistant sent the smallest useful request through the Claude API TypeScript SDK: an awaited `client.messages.create` with `model`, `max_tokens` and a `messages` array of `{ role, content }` objects. Its client was `new Anthropic()`, the no-argument form preferred for local development.

Three changes followed.

**The key.** The deployed service used a key that was not scoped to one workspace, so the constructor gained an `anthropic-workspace-id` entry under `defaultHeaders`. The `apiKey` option stayed unused, because it is meant only for cases where a specific key must be injected.

**The prompt.** A one-sentence instruction had been passed to `system` as a plain string. Once it became a long and stable text, the team switched to an array of text blocks so that a `cache_control` marker could make it cacheable.

**The user.** Requests needed a user profile attached. Profiles live in the non-beta namespace `client.userProfiles`, which offers `.create(...)`, `.retrieve(id)` and `.list()`. The profile's id, held below in `profileId`, travels as `user_profile_id`.

```typescript
const client = new Anthropic({
  defaultHeaders: { "anthropic-workspace-id": "wrkspc_..." },
});

const response = await client.messages.create({
  model: "claude-opus-5-6",
  max_tokens: 16000,
  user_profile_id: profileId,
  system: [
    { type: "text", text: STABLE_SYSTEM, cache_control: { type: "ephemeral" } },
  ],
  messages: [{ role: "user", content: "What can I cook with leeks and rice?" }],
});
```

The workspace id is set once on the client, whereas the profile id and the system prompt are fields of each request.